**Q: I want to see a plugin's past releases and pull down the actual files of one to read through. Can the Claude Enterprise Plugins API do that?**

Yes, through the plugin versions endpoints. Start with the history, then fetch the version you care about:

- `GET /v1/organizations/plugins/{plugin_id}/versions` returns the plugin's version history.
- `GET /v1/organizations/plugins/{plugin_id}/versions/{version}` looks up a single version.
- `GET /v1/organizations/plugins/{plugin_id}/versions/{version}/content` downloads the files of that version.

The fourth endpoint in the group goes the other way: `POST /v1/organizations/plugins/{plugin_id}/versions` uploads a new version of the plugin. With an Enterprise Admin API key, the three `GET` calls accept the `read:plugins` scope and the upload accepts `write:plugins`.